**`display` and `block_binding`: the adjustable parts of `thinking` in a thread**

`display` and `block_binding` are the only parts of `thinking` that can change within a Claude API message thread, which a request uses through the `thread` field. Everything else in the thinking configuration, including `type`, is fixed for the thread. `display` chooses which text thinking blocks hold. `block_binding` belongs to preserved thinking and needs the `thinking-binding-controls-2026-08-01` beta.